A review instructions file has no effect when it sits in or under a directory named `generated`, `example`, `examples`, `sample`, `samples`, `demo` or `demos`. The same holds for the test directory names `test`, `tests`, `__tests__`, `testdata`, `fixtures`, `__fixtures__`, `golden`, `corpus`, `snapshots` and `__snapshots__`. Claude Code's Code Review skips a `REVIEW.md` in those places, at any depth and regardless of case. Move the checks to the root `REVIEW.md` or to a parent subdirectory's file that is read.